Amazon Bedrock, Amazon Bedrock (bedrock-runtime), and Claude Platform on AWS are three routes to Claude on AWS, each with its own preserved thinking coverage. The first lists four models and the second lists nine, both for the Messages API only. The third lists seven models, for the Messages API and for Managed Agents. Preserved thinking determines which thinking blocks from earlier turns a supported model, such as Claude Opus 5.5, can use.